**Deleting Claude Enterprise conversations automatically**

Thirty days is the shortest period after which Claude Enterprise will delete conversation content on a schedule, and keeping nothing at all is not among the choices. An organization that sets no schedule keeps content with no end date, until administrators or members remove it themselves. Automatic deletion is controlled by the custom retention window. Separate retention rules apply to data reached through the Compliance API.